A personal access token or API key that an MCP server accepts as a fixed bearer token can be saved for an end user in a Claude Managed Agents (beta) vault without setting up any refresh flow. The developer supplies only the server's URL and the token, along with the type name, which for this case is `static_bearer`. For the Linear MCP server, the credential's `auth` value reads:

```json
{"type": "static_bearer", "mcp_server_url": "https://mcp.linear.app/mcp", "token": "lin_api_your_linear_key"}
```